**Choosing where fetchable URLs come from**

Every source of URLs is allowed for an agent's web_fetch tool unless the configuration narrows them. URLs can come from the results of custom tools, from web_search and web_fetch results, or from the text of user messages. To select which of these contribute fetchable URLs, a Managed Agents agent defined with the Anthropic Terraform provider's `anthropic_beta_agent` resource sets the optional `url_sources` attribute at `tools.agent_toolset_20260401.configs.web_fetch`. This entry leaves the attribute out, so all sources remain allowed:

```terraform
tools = [{
  agent_toolset_20260401 = {
    configs = [
      { web_fetch = { permission_policy = { always_ask = {} } } }
    ]
  }
}]
```